**Migration log: a Python browser-testing agent leaves Claude Sonnet 5 for Claude Opus 5.6**

*Morning.* We changed only the model ID, and the first Claude API request came back as a 400 error. The message opened with `'claude-opus-5-6' does not support tool types:` and went on to name `computer_20251124`, our declaration for computer use, the feature through which Claude operates the test machine's screen. Claude Opus 5.6 rejects every earlier version, `computer_20250124` included, and supports computer use through the `computer_toolset_20260801` toolset. Agents coming from Claude Opus 5, 4.8, 4.7, 4.6, 4.5 or 4.1 face the same change.

*Late morning.* The new request is shorter than the old one. We removed the `computer-use-2025-11-24` beta header, the tool's `name` and both display dimensions, and swapped `client.beta.messages.create` for the plain call:

```python
client.messages.create(
    model="claude-opus-5-6",
    max_tokens=4096,
    tools=[{"type": "computer_toolset_20260801"}],
    messages=[{"role": "user", "content": "Open the login page."}],
)
```

*Afternoon.* The agent loop, which executes Claude's requested actions and returns results, needed three repairs.

1. It took the first `tool_use` block of a turn and ignored the rest. Claude Opus 5.6 can send several actions at once, so the loop now walks through all of them.
2. Its dispatcher switched on `input.action`. With the toolset, each block's `name` field carries the action, so the dispatcher reads that instead.
3. Its result builder knew nothing about `toolset_name`. Every result now copies that value from the block it answers.

*Tomorrow.* These steps aren't the whole move, so we still have to work through the remaining changes for migrating from `computer_20251124`.